Anthropic's Rust SDK, added to a project as the `anthropic` crate, lets Rust applications call the Claude API. Two properties define it. It is async, so a call such as `client.messages().create(params)` is followed by `.await`. It is also fully typed: every request and every response has a Rust type, such as `MessageCreateParams` for a message request and `ContentBlock` for a piece of a reply's content. The library is in beta, and minor releases before version 1.0 can include breaking changes.